Real-time Buyer Intent and review insights held on the G2 platform can be brought into AI workflows through a plugin on the Claude marketplace. That plugin is the G2 MCP server, listed simply as G2. Its tagline on the marketplace states the aim in one line: "Bring real buyer signals into AI workflows."